**Q: My Claude Managed Agents session is stuck. My network dropped for a moment, my client reconnected to the event stream, and now nothing happens at all. Why?**

Most likely a tool call was waiting on your client when the stream dropped. If an `agent.tool_use`, `agent.mcp_tool_use` or `agent.custom_tool_use` event was pending, the session went idle. The SSE stream has no replay, so your reconnected client never answered, and the session deadlocked.

The answer depends on the call. One whose `evaluated_permission` is `ask` needs a `user.tool_confirmation` event. A custom tool's call needs a `user.custom_tool_result` event.

To find pending calls, open `GET /v1/sessions/{id}/events/stream` on each connect, fetch `GET /v1/sessions/{id}/events`, and dedupe by event ID before continuing.